Eight areas need checking before a remote MCP app is submitted to the Claude connector directory. Three concern tools: their annotations, their names, and the helper tools that only widgets use. Another three concern the widget itself: layout, theming and external links. The remaining two are auth and screenshots. This breakdown comes from `directory-checklist.md`, the submission checklist shipped with the `build-mcp-app` skill in the `mcp-server-dev` plugin.